Even 90% falls short in patent work, in the view of one company that builds patent AI with Claude. Its position is that the field is "not an area where 80% or even 90% is good enough," and that the work "has to be legally accurate, otherwise trust erodes." Those words come from Angel Wang, who is Partnerships Lead at Solve Intelligence, as quoted in Anthropic's case study.